Running a Claude API message thread (beta) by hand means remembering two rules: drop `system` and `tools` after the create request, and repeat fixed fields like `model` and `thinking` each turn. Breaking either by sending a create-only field or a changed fixed value gives a 400 error. Developers who would rather not track this can use the SDK thread helper, which strips the first pair and resends the fixed fields automatically. In Python it comes from `client.beta.messages.thread(...)`, and each turn goes through `thread.send(...)`.